The `/runbook` skill in Anthropic's Operations plugin ends its template with four sections, three of which are tables. Their column headers are:

```markdown
### Troubleshooting
| Symptom | Likely Cause | Fix |

### Escalation
| Situation | Contact | Method |

### History
| Date | Run By | Notes |
```

The fourth, Rollback, is placed between Troubleshooting and Escalation. It is not a table and describes how to undo the procedure if something goes wrong.